Finishing off a running tool call and getting changed files into a memory store both take time, and a self-hosted Claude Managed Agents (beta) worker does them only when it is canceled and left alive long enough. So wire the interrupt and terminate signals (SIGINT, SIGTERM) to cancellation before you need them. When the moment comes, hold back any forced kill while the worker wraps up, and begin the shutdown with SIGTERM.